# Which Claude for M365 collector do you have, and what will it receive?

A custom OpenTelemetry collector for Claude for Excel, PowerPoint, Word, and Outlook receives different content depending on how it was configured. It is either a standard setup or is delivered by an administrator-managed settings document, such as the one Claude for Government delivers.

| Question | Standard setup | Administrator-managed settings document |
| - | - | - |
| Which content is included? | All span attributes: prompt text, tool inputs and outputs, document URLs | Only the content categories the administrator selected |
| When are spans sent? | For every user turn | Only while traces are turned on |
| Are Claude's replies included? | No | Yes, if the Claude's responses category is selected |

**With a standard setup,** the allowlist filter that strips sensitive attributes on the Anthropic path does not run. Your organization owns the data and should scope access and retention for prompt, document, mailbox, and calendar content. Tool names on spans are still normalized: an MCP connector tool appears as `mcp_tool`, and any other name outside the add-in's own tools appears as `unknown_tool`.

**With a managed document,** log records for prompts, model calls, and tool calls go to `{your_url}/v1/logs`. Tool inputs arrive only if their category is selected. Tool outputs need both their category and traces turned on. Selecting Claude's responses records the reply as `response` on each model call's span and sends an `office_agent.assistant_response` log record for each completed call whose reply contains text.

The managed path also identifies the signed-in member on each turn's spans and log records through `user.email` and `user.account_uuid`, and adds `organization.id` with a Claude for Government sign-in. A model call that Claude makes while running a tool is the exception, reported with the model and token counts only.